# Runbook: bringing up the sandbox worker for wrapped MCP tools

**Scope.** This runbook covers the worker that serves an internal MCP server's tools as custom tools in a Claude Managed Agents self-hosted sandbox (beta). It assumes the tools are already declared on the agent. The worker class, `EnvironmentWorker`, exists only in the Python, TypeScript and Go SDKs; this deployment uses Python.

**Prepare the host.** Set `ANTHROPIC_ENVIRONMENT_KEY` and `ANTHROPIC_ENVIRONMENT_ID`. Create `/workspace`, because the working directory must exist before the worker starts.

**Start the process.**

```python
import asyncio
import os
from datetime import timedelta
from anthropic import AsyncAnthropic
from anthropic.lib.environments import EnvironmentWorker
from anthropic.lib.tools.agent_toolset import beta_agent_toolset_20260401
from anthropic.lib.tools.mcp import async_mcp_tool
from mcp import ClientSession
from mcp.client.streamable_http import streamable_http_client

MCP_SERVER_URL = "http://mcp.internal.example.com:8000/mcp"


async def main() -> None:
    environment_key = os.environ["ANTHROPIC_ENVIRONMENT_KEY"]
    environment_id = os.environ["ANTHROPIC_ENVIRONMENT_ID"]
    async with (
        streamable_http_client(MCP_SERVER_URL) as (read, write, _),
        ClientSession(
            read, write, read_timeout_seconds=timedelta(seconds=60)
        ) as mcp_session,
        AsyncAnthropic(auth_token=environment_key) as client,
    ):
        await mcp_session.initialize()
        listed = await mcp_session.list_tools()
        mcp_tools = [async_mcp_tool(tool, mcp_session) for tool in listed.tools]
        await EnvironmentWorker(
            client,
            environment_id=environment_id,
            environment_key=environment_key,
            workdir="/workspace",
            tools=lambda env: [*beta_agent_toolset_20260401(env), *mcp_tools],
        ).run()


asyncio.run(main())
```

**Expected behavior.** The worker makes one connection to the MCP server at startup and keeps that single session open until the process ends. With the 60-second read timeout, a tool call that hangs turns into an error result instead of a stalled call.

**Check the tool list.** The code calls `list_tools()` once. A server that splits its list into pages needs all of them declared on the agent, and this worker must list those same pages.

**Other languages.** The converted tools always sit beside the built-in toolset. Its function is `beta_agent_toolset_20260401()` in Python, `betaAgentToolset20260401()` in TypeScript and `agenttoolset.BetaAgentToolset20260401()` in Go.